Clients are stopped during a database restore of self-hosted Claude Managed Agents, and the operator has to decide when to let them back in. They stay off for as long as the deployment can't execute an agent's command, and troubleshooting continues in the meantime. The way to find out is to start a session on the restored deployment and have its agent run a command.